An operations engineer at a furniture retailer reviews each connector before the marketing team adds it to Claude. She wants to know how many tools this one exposes, what comes back, and how a follow-up request stays in the same conversation.

For Helena by Enrich Labs, the marketplace listing shows a single tool, `send_turn`. Each reply from Helena, the autonomous AI marketing agent behind the connector, returns four things:

- the final answer
- relevant links
- the actions and tools used
- a `sessionId` to continue the conversation

The actions and tools used let her team see what the agent did to reach its answer. The `sessionId` is the identifier that carries a conversation onward, so a later request about the same campaign can continue the earlier exchange.